**Why a blocked request may still go through in Claude Tag**

If one Claude Tag Bundle blocks a host and a session's request to it still succeeds, one possible cause is where the Bundles are attached. Claude Tag lets a Bundle that is attached closer to the Slack channel override a block. The rule concerns blocks set through Bundle Domains, the allow or block entries that a Bundle holds and that the Create Bundle Domain endpoint of the beta Claude Tag API adds.